**Q: No version.json in my Claude Desktop org plugin. Does it ever update?**

It can. `version.json` is the file in a plugin's folder whose `version` string, such as `{"version": "1.2.3"}`, normally triggers updates for plugins deployed through the system-wide `org-plugins/` directory in Claude Desktop on 3P. When a plugin doesn't include that file, Claude Desktop uses the modification time of the plugin's folder in place of a version string.

If you'd prefer to control rollouts with a value you set yourself, add `version.json` at the top level of the plugin's folder. From then on, update the plugin's files and change the `version` string for each release, and users get the change at their next launch.